Even with no legal entity in a country, a company may create a taxable permanent establishment (PE) there by hiring people in sales, business development or account management, or anyone with authority to negotiate or sign its contracts. Tax counsel has to assess this ahead of the first hire, since it is a matter of tax and not of employment law. Flagging the risk and routing it to tax counsel is what the `international-expansion` skill, in the employment-legal plugin of Anthropic's claude-for-legal repository, directs Claude to do.